`devexpress-blazor-ai-chat` is a skill in the DevExpress Blazor Components plugin in the Claude marketplace. It generates and configures DevExpress Blazor AI Chat, the component named `DxAIChat`, which is an AI-powered chat UI for Blazor apps. The skill is used for building conversational assistants and for integrating providers such as OpenAI, Azure OpenAI and Ollama.